Analysts at a utility company have no administrator password for their Ubuntu desktops, so each Claude Desktop update means a visit from Sofia in IT.

Each update of the offline package of Claude Desktop on third-party (3P) for Linux needs administrator rights. To update without a password prompt, Sofia adds the company's own apt repository, which serves the package, to each device's apt sources. She then runs these commands as root once a day, from a systemd timer or her management agent:

```bash
dpkg --configure -a
apt-get update
apt-get install -y --only-upgrade -o DPkg::Lock::Timeout=600 -o APT::Keep-Downloaded-Packages=false claude-desktop
apt-get clean
```

Her job must run all four commands, even if one fails. A clean run doesn't prove that an update happened, because the commands can succeed without an update when the repository is down. Sofia therefore monitors the version that each device has.